The Plugins page in Claude lists the user's own plugins first. It also has quick filters that narrow the list to skills or to connectors. Anthropic's Claude changelog described both features when it announced that this one page replaced the Skills, Connectors, and Plugins tabs, which had been separate until then.